**15 seconds, two directions and one file not to touch**

Fifteen seconds is the default spacing between memory syncs in a self-hosted Claude Managed Agents session. A sync follows tool calls and runs at most once in each interval. It uploads what the agent modified locally and writes to disk what changed remotely. A store directory can drop out of this process: deleting or editing its marker file makes the SDK's `EnvironmentWorker` (Python, TypeScript, Go) decline to sync that directory. The marker is named `.anthropic-memory-store`.